A technology lead at a small advisory firm signed the team into their portfolio platform weeks ago, yet an advisor's chat can't reach it today. He needs to know what the advisor should be told.

The portfolio-rebalance-review skill in Anthropic's Claude for Financial Advisors plugin covers this case. When `ListConnectors`, the connector registry call, returns entries, Claude is told to read the `enabledInChat` field rather than `connected`. An entry showing `connected: true` with `enabledInChat: false` describes a system that is authenticated but switched off for this particular chat. The skill has Claude tell the advisor they can enable it there, and not report the system as unconnected. An entry where `connected` is missing or `null` is treated as unknown, not as disconnected.